**Questions and answers: how Anthropic gets into a customer-held EFS bucket**

With Enterprise Frontier Safeguards (EFS), a customer can hold the Amazon S3 bucket that stores retained data. A CloudFormation template creates IAM roles in the customer's AWS account, and Anthropic assumes them. These answers cover the ingest, read, maintenance, media-erasure and verify roles.

*Can any identity in Anthropic's account assume a role?*
No. The trust statement `AnthropicRolesAssumeWithExternalIdAndPurpose` allows `sts:AssumeRole` only when four checks pass at once. The caller's ARN matches `arn:aws:iam::804820989669:role/anthropic-storage-broker-*`, `aws:PrincipalOrgID` is Anthropic's AWS organization ID, `sts:ExternalId` is this stack's value, and `sts:SourceIdentity` names a purpose that the role accepts.

*Where does the purpose come from?*
The caller sets it. A second statement, `AnthropicRolesNameTheirPurpose`, allows `sts:SetSourceIdentity` for the same `anthropic-storage-broker-*` roles in account `804820989669`, inside Anthropic's organization, and only for the values listed on that role.

*What is the external ID?*
It depends on the template condition `HasUserProfileId`. A bucket for one customer requires `anthropic-efs:${OrganizationId}:${UserProfileId}`, and the roles then accept only calls that Anthropic makes for that customer. An empty `UserProfileId` yields `anthropic-efs:${OrganizationId}`, and the roles accept calls for the whole organization, which can include the other customers of the company that owns it.

*Why does the published template show `o-xxxxxxxxxx`?*
That string is a placeholder for Anthropic's AWS organization ID:

```yaml
aws:PrincipalOrgID: o-xxxxxxxxxx
```

The template in Anthropic's documentation exists for review and must not be deployed. The deployable file comes from the Claude Console.